Claude Enterprise plans give admins control over who can use which products and connectors, the integrations that link Claude to outside tools. Admins also set spend limits for the organization at a granular level. Whichever way a tool is connected, Claude works within the user's existing permissions. Admins can restrict what an individual connector does as well, so Claude might be able to read Slack but not send messages on a user's behalf.